**Q: Windows. Claude Code admin policy. File or registry?**

Either one. Claude Code managed settings, the administrator policy for Claude Code, can live on Windows in the file `C:\Program Files\ClaudeCode\managed-settings.json` or in the `Settings` registry value under `HKLM\SOFTWARE\Policies\ClaudeCode`. These are Claude Code's locations, and they differ from the ones Claude Desktop uses. When you prepare to add a key for Claude Desktop on third-party (3P), check both places first. If the machine has both the file and the registry value, Claude Code by default ignores most keys in the file, so put your key in the registry value unless the guide you follow rules that out.